**I want to ship a fairly big Claude Code plugin as a zip from our download server, which bounces requests through a few redirects. What will Claude Code tolerate?**

For a plugin entry with an `archive` source, Claude Code downloads the zip from your server and enforces three limits. The download can be at most 256 MiB. Your server has 120 seconds to respond. At most five redirects are allowed.

Every redirect target in the chain must use `https://`, and none can point at a loopback, link-local or cloud-metadata host. Past these limits the download fails, so count the hops your server adds and check the scheme of each. Separate extraction limits apply after the zip arrives.